**Q: My app needs Claude to work with PDFs and images, and a colleague mentioned something about caching prompts. Where in the Claude Academy Bedrock course would I find those topics?**

All three are in one place: the "Features of Claude" module of the Claude Academy course "Claude with Amazon Bedrock". Its six lessons are extended thinking, image support, PDF support, citations, prompt caching and rules of prompt caching. The feature your colleague meant is prompt caching, which gets two lessons, with the second devoted to its rules. A quiz on features of Claude wraps up the module, which comes after "Retrieval Augmented Generation" and before "Model Context Protocol".